**Recipe: replace an outdated term in a folder of agent memories**

*Problem.* A product was renamed from "Atlas" to "Compass", and an agent built on Claude Managed Agents still has the old name in its memory store, the persistent set of text files that it reads and writes across sessions. Sessions may write to those files while the cleanup runs. The recipe uses the Python SDK, which sets the public beta header `agent-memory-2026-07-22` on memory store calls.

*Survey first.* A default listing uses `view="basic"` and returns metadata only, which is enough to see what is there. Results mix two entry types, so the loop checks `m.type`:

```python
for m in client.beta.memory_stores.memories.list(store.id, path_prefix="/"):
    if m.type == "memory":
        print(f"{m.path}  ({m.content_size_bytes} bytes, sha={m.content_sha256[:8]})")
    else:  # "memory_prefix"
        print(f"{m.path}/")
```

A `Memory` entry is a file, with a size and a hash. A `MemoryPrefix` entry is a directory-like node from hierarchical listing and has just a `path`.

*Then edit.* Searching text requires `content`, so this listing passes `view="full"`. Each write carries a `precondition` built from the hash of the memory as it was read:

```python
entries = list(client.beta.memory_stores.memories.list(
    store.id, path_prefix="/products/", view="full"
))
for m in entries:
    if m.type != "memory" or "Atlas" not in m.content:
        continue
    client.beta.memory_stores.memories.update(
        m.id,
        memory_store_id=store.id,
        content=m.content.replace("Atlas", "Compass"),
        precondition={"type": "content_sha256", "content_sha256": m.content_sha256},
    )
```

*Why the precondition is there.* It provides optimistic concurrency: the update goes through only if the content still matches the hash, so a concurrent writer's change isn't clobbered. No precondition type other than `content_sha256` is supported. When an update returns `409` `memory_precondition_failed_error`, re-read that memory, redo the replacement on the fresh text and retry.